**My understanding is that a portfolio review from the BlackRock Advisor Center plugin shows up right in the Claude conversation. Have I got that right, and does it work for a household too?**

You're right on the first point, and households are covered. The `portfolio-review` skill in the BlackRock Advisor Center plugin reviews a saved portfolio, household or model with Advisor Center analytics. Its output comes in four sections that are rendered inline in the chat. Content in the review includes a portfolio snapshot, stress scenarios, opportunities and fund health. The listing describes the subject of the review as a saved portfolio, household or model.